**Q: HIPAA "Enable" button is grayed out. We're on Claude Enterprise and I'm the Primary Owner. Bug?**

Not necessarily. Some Claude Enterprise organizations can't enable HIPAA from organization settings, even though an Enterprise plan is the required plan. Hover over the grayed-out "Enable" button in the HIPAA Compliance section, under Organization settings > Data and privacy, and it will show you the next step. If the message tells you to contact Anthropic Support, reach out to Support and request HIPAA. Sending the request doesn't finish the job: HIPAA isn't enabled for your organization until a checkmark appears in the HIPAA Compliance section.